**Giving Claude Tag AWS access with or without a stored key**

To let Claude in Claude Tag reach AWS without storing an access key in Claude, connect an IAM role: Claude presents a short-lived identity token, and the role's trust policy decides which tokens to accept. That setup is called an AWS role connection. An organization that wants to use a stored key instead has a different connection type available, the AWS SigV4 credential.